**Q: A coworker told me that the Ruby LSP plugin for Claude Code catches syntax errors but ignores lint problems. Is that true?**

Your coworker is half right. The analysis features of the Ruby LSP plugin surface both syntax errors and linting violations, and they show them inline. Syntax errors are code that isn't valid Ruby, while linting violations are code that breaks a linter's rules. The plugin's Claude marketplace listing names the two together.

The plugin supplies this analysis by integrating the Ruby Language Server into Claude Code, and diagnostics are among its listed features. It also includes code actions for quick fixes, as well as formatting support that keeps code consistent on save or on demand.